**Troubleshooting: a group shows a role ID that nobody recognizes**

*What you see.* A record from the Compliance API's List Compliance Groups endpoint has `"roles": ["rbac_role_01N2pQrS8tUvWxYz5AbCdEfGh"]`, and the team wants to know what that role is, what it allows and how it got there.

*Identify the role.* Entries in `roles` match the `id` values returned by List Compliance Roles, which pages through the roles defined on one organization:

```bash
curl --fail-with-body -sS \
  "https://api.anthropic.com/v1/compliance/organizations/91012d09-e48b-438e-a489-1bebfd8fa6f9/roles" \
  -H "x-api-key: $ANTHROPIC_COMPLIANCE_ACCESS_KEY" \
  -H "anthropic-version: 2026-10-21"
```

The matching record supplies the `name` and `description`. With the ID already in hand, Get Compliance Role retrieves that single role. Either call needs a Compliance Access Key carrying `read:compliance_org_data`.

*Find what it allows today.* The permissions currently granted to the role come from a separate endpoint, List Compliance Role Permissions.

*Find what changed.* Past role assignments and permission changes are audited through the Activity Feed. Query it for role-based access control (RBAC) activity types: `rbac_role_assigned` and `rbac_role_permission_added` are two examples.

*Check where the group came from.* Read `source_type` on the group record. A value of `direct` means someone created the group manually through claude.ai. A value of `scim` means an external identity provider synced it through SCIM (System for Cross-domain Identity Management). The field describes the group's origin, so it does not replace the Activity Feed query about role history.